`compact_20260112` is the context-management edit that enables threshold compaction in the Claude Messages API (beta header `compact-2026-01-12`). When input tokens reach its trigger, which is 150,000 by default, the API writes a summary and places it first in the assistant response's `content` array, as a block whose `type` is `compaction`. In the output below, a `text` block comes next.

```json
{
  "content": [
    {
      "type": "compaction",
      "content": "Summary of the conversation: The user requested help building a web scraper..."
    },
    {
      "type": "text",
      "text": "Based on our conversation so far..."
    }
  ]
}
```